Linked billing (beta) places two requirements on the developer who wants to offer it. First, the developer's own Claude organization must pay Anthropic directly, through either prepaid credits or invoiced billing. Second, the developer must register an OAuth app for the product, since Linked billing is a feature of Claude Platform OAuth and works through that app. Customers link their Claude organizations to the app, after which the developer can bill Claude API requests to them.